**Q: Claude Approvals said a reviewer was still missing, yet the PR merged anyway. Bug?**

Probably not. The Claude Approvals check, part of Claude Ship, reports who still has to approve under your policy file, but it blocks a merge only where you have made it a required check in GitHub. If it isn't required there, its report doesn't stop the merge. Also check whether you're in observe mode, where the check reports what your policy would decide and normally doesn't block merges. To have it gate merges, make **Claude Approvals** a required check in GitHub and enforce the policy instead of observing it. Claude Approvals is in public beta on Team and Enterprise plans.